**`context_tokens` in PreModelSwitch input: is that just the input token count?**

No, it is a combined figure. In the input that Claude Code (v2.1.251 or later) passes to a PreModelSwitch hook, which fires before a requested model switch, `context_tokens` is a number representing the tokens the next request will re-send as its prompt. Claude Code builds it by adding four counts from the last response in the main conversation: input tokens, cache read tokens, cache creation tokens, and output tokens.

If you switch models before Claude has produced any response in the session, the value is `0`, so a hook that reports or compares this number should handle that case. In a long session it can be large, for instance `"context_tokens": 182340`.